A project that calls Claude Mythos 5.1 or Claude Mythos 5.2 on the Messages API can have a safety classifier's refusal rerun on another model without writing retry code. The same holds for a project on Claude Fable 5, Claude Fable 5.1 or Claude Fable 5.2. Those five are the Mythos and Fable models listed for server-side fallback, a beta feature on the Claude API and on Claude Models on Google Cloud (Anthropic managed).